**When a health check passes but every Zoom Scribe call fails**

A health check can report that a Zoom Scribe integration is configured even though each real request is failing. One cause named in the Scribe 5-Minute Preflight Runbook, part of the partner-built Zoom plugin for Claude, is that the credentials hold placeholder text instead of real values, which a naive check can mistake for valid configuration. The runbook's remedy is to reject placeholder values outright, and the two examples it names are `${ZOOM_API_KEY}` and `${ZOOM_API_SECRET}`.